Can one Claude Enterprise organization use several AWS KMS keys, or trade its key for a new one later? The answer is no on both counts. Just one key can be added, it applies across the organization, and the addition is irreversible, with no removal or replacement. Should the key get deleted, Anthropic can't restore the data it protects. These are the terms of customer-managed encryption keys (CMEK) on Claude Enterprise.